Copying one entry to make another, the developer of a church-bulletin generator ends up unsure what identifier belongs where. She wants her agent to handle Word files and also follow the parish's own layout rules, which she uploaded earlier.

In Claude Managed Agents (beta), both abilities are skills, meaning reusable packages of expertise listed in the agent's `skills` array. The `type` of each entry decides what `skill_id` holds. With `"anthropic"`, the entry refers to a pre-built skill, and `skill_id` is its short name, such as `xlsx` or `docx`. With `"custom"`, the entry refers to a skill authored in her workspace, and `skill_id` is the `skill_*` ID that came back when she created it.

```python
skills=[
    {"type": "anthropic", "skill_id": "docx"},
    {"type": "custom", "skill_id": "skill_01AbCdEfGhIjKlMnOpQrStUv"},
]
```

This Python fragment goes into her `client.beta.agents.create` call.